`scvi.model.MULTIVI.setup_mudata` registers a combined RNA and ATAC MuData object for MultiVI, as shown in the scvi-tools skill of Anthropic's bio-research plugin. The call sets `rna_layer` and `atac_layer` to `"counts"`, and `batch_key="batch"` is optional. Its `modalities` dictionary maps `rna_layer` and `batch_key` to the `"rna"` modality and `atac_layer` to the `"atac"` modality.

```python
scvi.model.MULTIVI.setup_mudata(
    mdata,
    rna_layer="counts",
    atac_layer="counts",
    batch_key="batch",  # Optional
    modalities={
        "rna_layer": "rna",
        "batch_key": "rna",
        "atac_layer": "atac"
    }
)
```